A solar-panel installer's quoting agent needs a certificate authority for its tunnel, and the developer reaches for a bare `openssl req -x509` one-liner from his shell history. He is manually provisioning MCP tunnels on Claude Platform (research preview) with the Anthropic Helm chart. His one-liner names no extensions, so it depends on the distro's `openssl.cnf` defaults.

Stating the extensions explicitly makes the self-signed CA meet the tunnel certificate requirements whatever those defaults are. With OpenSSL 1.1.1 or later and an existing `data` directory, he runs:

```bash
openssl req -x509 -newkey rsa:2048 -nodes \
  -keyout data/ca.key -out data/ca.crt \
  -days 3650 -subj "/CN=mcp-tunnel-ca" \
  -addext "basicConstraints=critical,CA:TRUE" \
  -addext "keyUsage=critical,keyCertSign,cRLSign" \
  -addext "subjectKeyIdentifier=hash"
```

The command writes an RSA 2048 key to `data/ca.key` and a 3650-day certificate to `data/ca.crt`. He registers the certificate in the Claude Console and keeps the key for signing server certificates.